"Allow members to export their own data" is an organization setting on Claude Team and Enterprise plans. Once an Owner or Primary Owner turns it on, members can export their own chats by opening Settings > Privacy on the web app or Claude Desktop and clicking "Export data". A member who doesn't see that button should ask an owner whether the setting is on.